Claude Opus 5.5's results in Anthropic's output-cap benchmark, which limits the tokens an agent turn can generate on about 130 internal repository tasks, came from runs at its default effort, `medium`. With a 16,384-token cap it solved 57.6%, the average of two runs (58.2% and 57.0%). With 64,000 it solved 75.6%, and with 128,000 it solved 68.9%. Those last two figures are single runs, and the cap cut off no attempt in either one, so the cap is not the reason they differ.